**Q: I thought Claude Code always asks before touching files. In the desktop app it edited my code on its own and showed "+12 -1". What happened?**

Your session was likely in **Auto** or **Accept edits** mode. In the Claude desktop app's **Code** tab, the permission mode determines whether Claude waits for your approval, and it appears in the row under the prompt box. In Auto or Accept edits mode, Claude applies its file changes without waiting, and an indicator such as `+12 -1` appears so that you can review those changes in the diff view. To approve changes before they are applied, use **Manual** mode, in which Claude proposes each change and waits for you.